Anthropic's Enterprise AI Transformation Guide for Retail describes how a retail organization could look different six months from now. It pictures customer service handling peak holiday volumes without adding temporary staff, and category managers making buying decisions informed by AI-powered demand forecasts that account for thousands of variables. It also pictures marketing teams generating personalized content for hundreds of customer segments, with conversion rates improving through better-targeted messaging. The guide presents these as a vision of what could happen.